An insurance back-office team copied a published cost estimate for legal summarization into its project plan. After a pilot, some policy documents produced longer summaries than others, and the same document gave different lengths on two runs.

That variation is expected on the Claude API: summary output length differs by document and between runs, so the team's cost might not match a published estimate. Anthropic suggests building the estimate from the team's own material in three steps. First, summarize a handful of its real documents. Second, take the token counts of each response and multiply them by the rates for the model in use. On Claude Opus 5.6, those are $4.00 USD per million input tokens and $20.00 USD per million output tokens. Third, average the per-document costs and scale that average to the total number of documents in the project.